**Structured outputs and two related schema features**

Structured outputs, a Claude Platform feature, make Claude's response conform to a JSON schema that you supply. Strict tool use belongs to the Messages API and targets something else: the inputs Claude writes for a tool, which must then follow that tool's JSON Schema. Typed structured output helpers live in the SDKs, where they derive the JSON schema from a type in your code and parse Claude's response back into that type.